**`clear_thinking_20251015` and `compact_20260112`: the two accepted forms**

`clear_thinking_20251015` and `compact_20260112` are the only context management edits that a message thread (beta, Claude Messages API) accepts, each in one form. The first needs `keep: "all"`. The second, compaction at a token threshold, needs `pause_after_compaction` set to `true` (the default is `false`) and no `instructions`; that form is available on the Claude API, Claude Platform on AWS, and Claude in Microsoft Foundry. A 400 error results from `clear_tool_uses_20250919`, from another or missing `keep`, and from any other threshold compaction form.